**Q: Before I roll the Type plugin out to my team: I'm assuming Claude's access just follows whatever permissions each person already has in Type. Correct? And where does the work end up?**

Your assumption is correct, with one more factor. According to Type's Claude marketplace listing, access follows two things: the Type organization that the user selects during sign-in, and that user's existing permissions. As for location, the listing says work stays organized in Spaces and Channels, which are Type's names for the places where the work is kept in its shared workspace. Teammates can find the work there and build on it.